**Q: I keep seeing "User Profiles" mentioned for Claude Platform. What can I do with them in code, and can I assume they work identically on every cloud?**

User Profiles on Claude Platform can be created, updated and deleted. You can also attribute a request to a profile, meaning the request is linked to that profile, and this is done from the SDKs. Anthropic provides code for creating a profile and attributing requests in each SDK.

Do not assume identical behavior across clouds. Each cloud platform has its own rules for user profiles, so check the rules for the platform you deploy on before carrying over an implementation built for a different one.